API keys for Claude Platform on AWS are that platform's own keys, and the AWS Console is the place to create them. This makes Claude Platform on AWS a special case. The Developer API keys used otherwise on Claude Platform, meaning personal, service account and legacy workspace keys, come from the API keys page in the Claude Console (`platform.claude.com/keys/api-keys`).